**Q: My repo has a git submodule. I recall agent view refusing to force-delete a session because of a "nested repository". Is a submodule still a dead end?**

Claude Code v2.1.274 relaxed that. The case is a session delete in agent view (research preview) that is refused because git or your `WorktreeRemove` hook couldn't remove the session's worktree. After that release, a checked-out submodule that Claude Code verifies has no uncommitted changes to tracked files no longer blocked the offer to delete again and remove the directory anyway.

Uncommitted work inside a checked-out submodule counts as uncommitted changes, and the message names the submodule. Before v2.1.274, any submodule checkout in the worktree blocked the offer, with a message saying that the worktree contains a nested repository.